`network.deniedDomains`, `filesystem.denyRead` and `filesystem.denyWrite` are the deny lists in the Claude Code managed `sandbox` block, and on v2.1.283 or later an error in them suspends the matching allow lists. While `network.deniedDomains` or any of its entries is invalid, Claude Code withholds `network.allowedDomains`, so the managed allowlist grants nothing. While `filesystem.denyRead`, `filesystem.denyWrite` or any entry in either is invalid, it withholds both `filesystem.allowRead` and `filesystem.allowWrite`. The allow lists return once you fix the deny list.